**Getting a conversation past midnight**

An app writes today's date into `system`. When the date rolls over, thinking that Claude Fable 5.2 already produced fails the prefix check, and the next request gets a 400 error. For the conversation to continue, the Claude API can discard the invalid blocks without billing for them, although discarding can cost more. Request this with the beta header `thinking-binding-controls-2026-08-01` and `thinking.block_binding.prefix_mismatch_behavior` set to `"drop_block"`. Each later request in that conversation needs the value too. Don't apply it to all conversations to hide errors.